**Q: The ad rules in the Claude Cookbook moderation notebook look realistic. Can I copy them as our advertising policy? And is the code only good for ads?**

Don't copy the rules. Everything in the notebook for "Content policy enforcement with Claude" is synthetic: the companies, brands, policies and creative images were made up. The rules illustrate a pattern, do not represent real advertising or moderation requirements, and must not be used as compliance guidance. The code is not limited to ads. The worked example is ad-creative clearance for Northwind, a fictional media network, and two more domains, marketplace listings and community content, reuse every line of that code. Each domain ships with its own schemas, policy documents and labeled samples under `data/<domain>/`.